**`tags.claude_apps[<key>]` combined with `claude_project_id`**

The group-by value `tags.claude_apps[<key>]` groups a report by a tag with chat and session tags included. In Claude Platform's Usage and Cost Analytics API (beta header `analytics-usage-cost-2026-08-24`), it starts from the limits on grouping by project tag and adds some differences. One concerns `claude_project_id`: when both are in `group_by[]`, `time_bucket_width` must be `1d` or not set.

```
group_by[]=tags.claude_apps[cost_code]
group_by[]=claude_project_id
```

The bucket parameter is `timeBucketWidth` in Java and PHP and `TimeBucketWidth` in C# and Go.